**How do I build the list of CAs in use on a Claude Enterprise MCP tunnel?**

*I'm the engineer, and our Owner asked for the certificate authorities we expect on the tunnel. Is it enough to look at the running deployment?*

Running deployments alone would leave gaps. Print the CA fingerprint for every install of the tunnel, which includes stopped installs and any that share a cluster or host with another. Target each install individually. On Helm, that means using the install's own name and its own cluster context. On Docker Compose, use that install's own deployment directory. The fingerprints are the start of your list. A proxy can still use an old CA that the command doesn't print, so you may need to add some from your records before the Owner compares the list with **Certificates**.